**Keyboard shortcuts for Claude Code in JetBrains IDEs? I switch between a Mac and a Linux box.**

The Claude Code JetBrains plugin gives you one shortcut for launching and one for referencing files.

| Action | Mac | Windows and Linux |
|---|---|---|
| Open Claude Code from the editor | `Cmd+Esc` | `Ctrl+Esc` |
| Insert a file reference | `Cmd+Option+K` | `Alt+Ctrl+K` |

If you prefer the mouse for launching, the Claude Code button in the IDE's UI opens Claude Code as well.

A file reference points Claude Code at a file in your project. An inserted reference looks like this:

```text
@src/auth.ts#L1-99
```

On your Mac, then, press `Cmd+Esc` and `Cmd+Option+K`. On the Linux machine, the same two actions are `Ctrl+Esc` and `Alt+Ctrl+K`.